# Forum answer: "Where does my CLI's API key go in Claude Managed Agents?"

> My agent on Claude Managed Agents runs a shipping carrier's command-line tool, which needs an API key. The carrier has no MCP server. We may also move tool execution onto our own machines later.

Start with Vaults, the credential store in Claude Managed Agents (currently in beta). It covers MCP authentication as well as keys for CLIs and SDKs, and its credential types are `mcp_oauth`, `static_bearer` and `environment_variable`.

Your case, a non-MCP API or CLI that needs a secret, is the one `environment_variable` is meant for. The secret is substituted at egress, meaning as the request goes out.

The planned move changes the answer. Running tools on your own infrastructure or VPC is done with a self-hosted sandbox, which has three parts:

- The declaration `config:{type:"self_hosted"}`.
- The key `ANTHROPIC_ENVIRONMENT_KEY`.
- A worker, started from the SDK with `EnvironmentWorker.run()` or from the `ant` CLI:

```
ant beta:worker poll
```

Self-hosted sandboxes are a case where the `environment_variable` credential does not fit. The alternative there is a custom tool that keeps the secret on the host side.

| Where the tools execute | How the carrier key is handled |
|---|---|
| The container that Managed Agents provisions per session | Vault credential of type `environment_variable` |
| Your self-hosted sandbox | Custom tool, with the secret held host-side |